**How to run a prior art search with the Patlytics plugin**

Patlytics is listed in the Claude marketplace as a plugin for prior art, claims and portfolio search. Its listing calls the search concept-level and AI-native, working semantically instead of by keyword, which affects how a query should be written.

1. **Write a full description of the invention.** Because the search works on meaning, the Patlytics listing says that a richer description returns better results. Cover how the invention works, the problem it solves and its components.

2. **Decide whether to anchor the search.** Semantic patent search in the connector can be anchored to a reference patent. The anchor is optional, so a prose description can be used without one.

3. **Look up the patents of interest.** Patent lookup returns bibliographic data together with the full claims.

4. **Extend the search beyond patents.** The connector also searches non-patent literature, and it does so via OpenAlex.

5. **Move to the web app for deeper work.** Freedom-to-operate opinions, infringement and invalidity claim charts, and patent drafting run in the Patlytics web app. Every result from the connector carries a link to that app.